Public structs and enums in the Anthropic SDK for Rust are `#[non_exhaustive]` or have private fields, so a new field, variant or enum value is not a break. An enum or a union keeps what it doesn't know in `Unknown`, or in `Other` where the spec allows any text. Anything with a public path from the crate root is public, and new things start as `pub(crate)`. Deprecations are written with this attribute:

```rust
#[deprecated(note = "use …")]
```